After retiring from carpentry, a man plans to open an Etsy shop for wooden toys. He has no idea who the biggest sellers in that corner of Etsy are, and he wants to find out before he lists anything.

The `top-shops-in-category` skill gives him that view. It is part of Competitor Shop Tracker for Etsy, a plugin in the Claude marketplace, and it shows the leading Etsy shops of a category. The leaders can be shown by one of three measures: sales, reviews or listings.

Questions such as who sells most in a category, or requests for top Etsy shops or best sellers in a niche, are what the skill is meant for. The carpenter might look at the leaders by sales, then by reviews. The plugin's `follow-competitor-shops` skill can save any shop he wants to keep watching.